A tool call in a Claude Managed Agents session can pause for the developer's approval when the agent's built-in toolset uses the `auto` policy. If nobody is watching the run, the answer to give is `deny`, and answering `allow` to every paused call is never appropriate. Under the `managed-agents-2026-04-01` beta, the policy is written as an object with a `type` field in the `default_config` of the `agent_toolset_20260401` entry: `"permission_policy": { "type": "auto" }`.